An in-house lawyer is reading vendor terms before her company's sales team adds a contact-finding tool to Claude. She wants to know who decides why a lookup is made, and where the vendor's commitments are written down.

The tool is FullEnrich, and its Claude marketplace listing answers this for Waterfall Enrichment, the service that queries third-party contact-data providers in sequence. According to the listing, FullEnrich processes these lookups on the customer's instructions under its Data Processing Agreement (DPA). The customer, here the lawyer's company, determines the purpose and the appropriate legal basis.

For the CCPA, the listing points to a specific place: commitments for Waterfall Enrichment are set out in section 3 of the DPA. The agreement is published at https://fullenrich.com/data-processing-agreement, so she can read that section directly.